Long sequential tool loops, or turns packed with text and image blocks, can break Claude prompt caching between one request and the next. Once a turn contributes over 20 positions, the following request's `cache_control` breakpoint may be too far from the old entry to find it, and the miss is silent. Two placements prevent this: keep the marker no more than 20 positions from the last block cached in the previous turn, or add an intermediate breakpoint every ~15 positions through the long turn.